The `agent` parameter of `client.beta.sessions.create` in the Anthropic Python SDK points a Claude Managed Agents session at an existing agent. It accepts a plain ID string, or a dictionary with `type` set to `"agent"` plus the agent's `id` and `version`. In the code below, `agent` and `environment` are objects created earlier.

```python
# Plain ID
client.beta.sessions.create(
    agent=agent.id,
    environment_id=environment.id,
    async_tools={"type": "enabled"},
)

# ID and version
client.beta.sessions.create(
    agent={"type": "agent", "id": agent.id, "version": agent.version},
    environment_id=environment.id,
    async_tools={"type": "enabled"},
)
```